**Same-name `tool_definition`: replacement and conflict**

A `tool_definition` that reuses a tool's name with different content replaces the earlier definition, starting at the system message that carries it. Under the Claude Messages API's `inline-tools-2026-09-15` beta, this is how to change a schema or move a server tool to a newer version. The replacement must be the same type of tool. If the name belongs to a different type, the request returns a 400 error with `error.details.error_code` set to `tool_name_conflict`. A newer version of the same tool is not treated as a different type.